**Automating a Zoom Virtual Agent knowledge base over the API. Which auth variables?**

Four Server-to-Server (S2S) OAuth variables, as listed under Knowledge Base API Automation in the virtual-agent skill of the partner-built Zoom plugin in Anthropic's knowledge-work-plugins repository.

`ZOOM_ACCOUNT_ID` is the account ID for the S2S OAuth app. `ZOOM_CLIENT_ID` is the S2S OAuth client ID, and `ZOOM_CLIENT_SECRET` is the matching S2S OAuth client secret. `ZOOM_ACCESS_TOKEN` is the bearer token used at runtime, and the skill notes that it is short-lived. The same group also contains `ZVA_KB_ID`, which names the knowledge base for custom API sync and is an identifier, separate from the four OAuth values.